Keeping Claude out of a folder of API keys while letting it change application code freely is Rafael's goal for his data science project. He starts drafting one entry per tool (Read, Grep, Glob, LSP, Edit, Write, NotebookEdit) and the list quickly gets unwieldy.

Claude Code's permission rules group these tools under two path-pattern formats, in which the text in parentheses is a pattern for file paths:

```text
Read(~/secrets/**)
Edit(/src/**)
```

A `Read(...)` rule applies to four tools: Read, Grep, Glob and LSP. An `Edit(...)` rule applies to three: Edit, Write and NotebookEdit.

Rafael therefore puts `Read(~/secrets/**)` in `permissions.deny` and `Edit(/src/**)` in `permissions.allow` in his settings. The deny entry reaches Grep, Glob and LSP along with Read, and the allow entry covers the Write and NotebookEdit tools on the matched paths along with Edit.